# Design note: what Auto-connect in Claude Desktop changes beyond the server entry

**Scope of this note.** **Auto-connect** (`oauth.autoConnect`) signs Windows users in to a managed MCP server with their Windows account. It requires Claude Desktop 20.10192.0 or later and the **OAuth** setting **Bring your own client**. This note covers AD FS, other providers that accept the Windows sign-in, and devices where the user is unknown.

**Device policy.** With AD FS, the entry points to the address that ends in `/adfs` in **Authorization server**, or uses **Authorization URL** and **Token URL**. Every device also needs the federation service address, such as `https://adfs.example.com`, in the Local intranet zone, set through the Group Policy setting **Site to Zone Assignment List**. A provider other than AD FS or Microsoft Entra ID needs its address in that zone too, plus an entry in **Additional redirect referrer hosts** for any host to which it forwards the sign-in.

**Federation server.** AD FS has to accept the Windows sign-in, which takes one PowerShell command on the AD FS server:

```powershell
Set-AdfsProperties -WIASupportedUserAgents ((Get-AdfsProperties).WIASupportedUserAgents + "Windows NT 10.0")
```

Its side effect is that other browsers on Windows 10 and Windows 11 can sign in with the Windows account as well.

**Unknown users.** Claude Desktop normally compares the account's user name or email address with the person signed in to the app. It has nothing to compare when both conditions hold:

- Users sign in neither with a Claude account nor to a bootstrap server.
- The organization uses an API key, a credential helper, AWS sign-in, an AWS profile, gcloud sign-in, or a Google credentials file for the model provider.

The Windows account is then accepted with no name comparison. The exception is a Windows account under which several people have used Claude Desktop, where no sign-in is tried.